Grace maintains a help desk for a hosting company. Her test agent has a way to fetch account details, but it answers complaints straight from the ticket text and misses facts that sit in the customer record.

An explicit system prompt instruction addresses this in the customer-support breakout of Anthropic's agent-sdk-workshop repository. The starting `SYSTEM_PROMPT` in `config.py` says "Look up the customer — their plan tier and history affect what you can offer". On ticket T-1050, that line makes the breakout's agent call the `lookup_customer` tool, which shows this for customer C-5560:

```
status: past_due
```

That status changes the meaning of the ticket, because on this past-due account both $149 charges are legitimate. Under the lazy prompt, which has no lookup instruction, the agent typically never looks up the account and refunds $149. Grace can test both prompts with `./workshop breakout customer-support`.